**Our helpdesk widget passes whatever the visitor types straight to the agent. The server can tell that apart from my own instructions, right?**

No. In Claude Managed Agents (beta), the `auto` permission policy, where the server evaluates each tool call, treats all text in `user.message` events as your instruction. The description in a `user.define_outcome` event is treated the same way. Visitor text that your application relays therefore carries the same weight as text you wrote.

When you relay end-user text, set `always_ask` on `bash` so that each command waits for approval, and do the same for any custom tool that such text alone should not be able to trigger. In Python, the `bash` entry in the agent toolset's `configs` looks like this:

```python
{"name": "bash", "enabled": True, "permission_policy": {"type": "always_ask"}}
```